The AI Integration guide in the Zoom plugin for Claude, part of Anthropic's knowledge-work-plugins repository, treats action items and summarization differently in its latency table. Action item extraction has a target under 5 seconds, and the recommendation is to process paragraph by paragraph. Summarization has no figure in seconds: its target is listed as post-meeting, with the recommendation to process after the meeting ends.